**If I pin `anthropic` at 0.x, will my `claude-instant` job keep running?** It calls `client.completions.create()` and I'd prefer not to touch it.

Pinning won't rescue it. Retired models such as `claude-instant-*` and `claude-2.x` return a 404 no matter which version of the `anthropic` Python SDK sends the request. Most code still written against Text Completions, the older prompt-string API at `/v1/complete`, names one of those models.

SDK 1.x also removes `client.completions.create()`, so upgrading means porting the call to `client.messages.create()`. Check the model while you do that. If it is still served, you can keep it. If it is retired, switching to `claude-opus-5-6` gets the code running again. Then validate your prompts against the new model, because they were written in the completions era for a different one.